Company background fills 6-10 pages of an initiation report, a format that must also come with an XLS model. In an earnings update, written for clients already familiar with the company, background shrinks to a brief mention and the XLS model becomes optional. That comparison appears in earnings-analysis, a skill of the earnings-reviewer agent plugin in the anthropics/financial-services GitHub repository.